# Review Comments on Four Draft Claude Code Prompts

A teammate shared four prompts they planned to send to Claude Code. These are the review notes.

**Draft 1: a numbered list of files to open and edit in order to add rate limiting.**

The list is unnecessary. Say what you want and let Claude Code locate the files. This version has no path in it:

```text
add rate limiting to the public API and make sure existing tests still pass
```

**Draft 2: `make the bundle smaller`**

Nothing here says when to stop. For performance or coverage goals, supply a metric and a threshold so that completion is unambiguous:

```text
get the bundle size under 200KB and show me what you removed
```

**Draft 3: `the build is broken, something about an import`**

This is your summary of the error, and Claude Code should be reading the error itself. Type `@` to reference the log file:

```text
why is the build failing? @build.log
```

When you want a repair and not only a diagnosis, paste the error output first and follow it with `here is a build error. fix the root cause and verify the build succeeds`.

**Draft 4: a paragraph describing what the Kubernetes dashboard shows.**

Replace the paragraph with the image. Paste, drag, or @-mention a screenshot, then ask for the reason and the commands:

```text
here is a screenshot of our Kubernetes dashboard. walk me through why this pod is failing and give me the exact commands to fix it
```

Drafts 3 and 4 share a flaw. Errors, logs, screenshots, and plan output can all go directly into a Claude Code prompt, so none of them needs retelling.